Claude Platform MCP tunnels let your own software use a Model Context Protocol (MCP) server that is inside your private network. The software in question is an app or agent built with the Messages API or with Claude Managed Agents. A tunnel gives Claude a path to the private server. Note the status before you plan around it: on Claude Platform this is a research preview, and you have to request access to use it.